A project manager wants a quick view of which states have had their Medicaid manual links collected and whether anything odd turned up. The fraud-detection skill in Anthropic's healthcare plugin (anthropics/healthcare) keeps that view in `STATES.md`, the checklist for its state policy crawl. Per `state-policy/CRAWL.md`, once Claude has written a state's `<state>.json` config, it updates that state's row: it flips `[ ]` to `[x]` and fills in the Index URL, the PDF count and a one-line note. The example note given is "TMHP portal, login-gated for fee schedules but manuals are public". The same file also drives the loop, which always takes the first row still marked `[ ]`.